# Worked example: changing the connection for Claude for Microsoft 365

An admin manages Claude for Microsoft 365 through the Enterprise Admin Console, and members have signed in from the add-in. Two connection changes are planned.

**First change: the gateway gets a new address.** The members' tokens remain valid, so nobody has to log out. A new gateway address or header takes effect without a logout as long as the member's token still works.

**Second change: the organization moves from the gateway to Foundry.** The general rule for a changed connection now applies, and the admin asks members to select "Logout" and sign in again. The announcement says that "Logout" is in the "More options" menu, followed by "Sign out" if prompted, and warns that logging out permanently deletes saved Outlook conversations, the writing style, and what Claude has learned about the member's writing.

After authorizing in the browser, members supply what the provider needs:

| Provider | Entered in the add-in |
| - | - |
| Gateway | A token |
| Foundry | An API key |
| Vertex AI | A client ID and secret, then a code copied with "Copy sign-in code" after a work Google sign-in |
| Bedrock | Nothing; the Microsoft work account is used |

This admin has also set up Microsoft sign-in for Foundry, which works only in Microsoft's commercial cloud and only where Office itself signs in for the add-in. Where it's available but the add-in can't sign in or renew the token unaided, "Use your Microsoft account" appears above the connection form. A member who doesn't see that button, or whom it doesn't connect, enters the API key and selects "Continue". Someone who finishes in Excel and is later asked to log in from Word repeats the login, authorization, and credential steps in Word.